`POST /v1/files` is the Files API request that uploads a file to a self-hosted Claude Managed Agents server, where the API is in preview. These uploads can be large and slow, so any proxy in front of the server has to accommodate them. For this endpoint, a proxy must allow 500 MB request bodies and requests that last 50 minutes.